The lock file of the `ide` MCP server holds the auth token that the Claude Code CLI presents when it connects to the Claude Code VS Code extension. On macOS and Linux, the file has `0600` permissions, so only the user running VS Code can read it. It normally lives in `~/.claude/ide/`. If VS Code is started with `CLAUDE_CONFIG_DIR` in its environment, the lock file is written to `$CLAUDE_CONFIG_DIR/ide/` instead.